Showing code in a Slack message takes backticks: single ones for inline code, as in `` `code` ``, and triple ones for a block, as in `` ```code``` ``. Quoting uses `> text`. For lists, `- item` or `• item` gives bullets, while `1. item` gives numbering. All of these are part of Slack's markup syntax, mrkdwn, as laid out by `slack-messaging`, a skill in the partner-built Slack plugin in the anthropics/knowledge-work-plugins repository.